**Spotting which snapshot recorded a removal**

Imagine a memory has vanished from a Claude Managed Agents (beta) memory store and a developer is scanning the store's version history, the immutable snapshots written for each change. The snapshot of interest is the one marked `deleted`. Snapshots for a newly written memory are marked `created`, and those for changes to an existing memory are marked `modified`. That marker is stored in the `operation` field of each memory version, and these three strings are its possible values.